**Q: Which Ontora connector tools handle campaigns and participants?**

The Ontora connector in the Claude marketplace has a set of tools for interview campaigns, which are groups of interviews around a shared topic, and for the people taking part. Those named for campaigns are `create_campaign`, `get_campaign`, `list_campaigns`, `pause_campaign`, `resume_campaign`, `get_campaign_coverage` and `list_campaign_conversations`. For participants there are `add_contacts` and `find_participants`. The set also includes `get_progress` and `get_interview_guide`. Ontora's listing says users can create and edit campaigns, add participants, track progress, and start, pause or resume campaigns through Claude, and it warns that starting a campaign can send invitations to participants.